`urlPolicy`, `filePolicy` and `confirm` are developer-supplied checks for the beta browser toolset (`browser_toolset_20260801`) in the Anthropic TypeScript SDK. The SDK runs them before a call from the model reaches the driver, the developer's subclass that controls the browser. `urlPolicy` applies to the `navigate` member and `filePolicy` applies to the `file_upload` member. `confirm` comes after those policies and applies to every call, whichever member the model asked for.